During review of a pull request for a comic-book lettering pipeline, one line stood out. A teammate had copied it from a newer agent in order to stop an older one from asking a second model for guidance:

```json
{"type": "multiagent_20261001", "advisor": {"type": "disabled"}}
```

The older agent's `multiagent` block has the type `coordinator`, so the reviewer should block the merge. In Claude Managed Agents (beta), a change of multiagent type replaces the whole block. Sending this value to a `coordinator`-type agent drops its `agents` list, taking the lettering and proofing helpers with it, and `subagents` and `workflows` take their defaults, which are on. The correct removal of the advisor keeps the type: resend the `coordinator` block without the advisor entry in `agents`, or send `"multiagent": null` if the advisor was the only entry.